Service of litigation, or receipt of a demand with a threat of suit, means a hold notice goes out that same day under the Litigation Counsel plugin (`litigation-legal`) in anthropics/claude-for-legal. Urgency is one of six issuance inputs. The others are scope, custodians, effective date, a date range (usually starting at or before the triggering event and continuing through the present and onward), and systems: email, Slack/Teams, file shares, devices including BYOD where applicable, Jira/Asana, CRM and legacy systems. The `/legal-hold` skill gathers all six.